**Can sandboxed code redeem a refusal's credit token?**

Not when the sandbox has limited networking. Claude Platform declines a fallback credit token on any retry that such code sends, and the remedy is to make the retry with no token. The token in question is the one a refusal can carry in the fallback credit beta (`fallback-credit-2026-07-01`) for retrying on another model. Handlers can recognize the case by a 400 `invalid_request_error` with the message `fallback_credit_token: cannot be redeemed from a sandbox with restricted network access; retry without it`.